**Q: I've written plenty of non-interactive slash commands. What do the interactive ones put in their frontmatter?**

In the example commands from the plugin-dev command-development skill (`anthropics/claude-plugins-official`), AskUserQuestion, the tool that prompts the user with questions, appears in the `allowed-tools` field of the YAML frontmatter next to whatever other tools the command needs. The basic setup command, which asks questions and then creates a configuration file, pairs it with Write:

```markdown
---
description: Interactive setup command
allowed-tools: AskUserQuestion, Write
---
```

The multi-stage workflow, which goes on to execute setup steps, lists more tools:

```markdown
---
description: Multi-stage interactive workflow
allowed-tools: AskUserQuestion, Read, Write, Bash
---
```

Both Claude Code command examples also include a `description` field.